While tidying settings, a systems administrator named Ingrid finds `sts.amazonaws.com` still on the list of hosts Claude may call. She leaves it, reasoning that Claude must need it to log in to AWS at all.

It doesn't. With a Claude Tag AWS role connection, the sign-in goes to the AWS Security Token Service (STS) from Anthropic's side and needs no entry under **Allowed hosts**. The host is required only for the first connectivity check, which is Claude's own request to `sts.amazonaws.com`.

Keeping it carries a risk. While the host is listed, Claude can send any STS request signed with the role's credentials. If the role is allowed to assume another role, the credentials AWS returns are readable in Claude's sandbox. Once the check has passed, Ingrid should remove the host in the **Edit connection** dialog, opened from the connection's row on the **Claude's connectors** tab.